**A build is running through Claude's async tools and my loop is blocked on it. If the user types something, do they have to sit tight until the build finishes?**

They shouldn't have to. With async tools on the Messages API, the waiting happens in your application and no request is open during it, so you can end a wait yourself. A loop that accepts new user messages should stop waiting once one arrives.

There are two places to handle. One is the hold, when Claude has called the `wait` tool and you've left that call unanswered. The other comes after Claude ends its turn while a call is still running and your loop waits for a result. Anthropic's reference Python loop takes only an initial user message, so add both interruptions yourself.